An administrator at a Claude Enterprise organization who wants to see which Claude Code managed settings one particular RBAC Group has can fetch them through the Claude API. The request is a `GET` to `/v1/organizations/claude_code/managed_settings/rbac_groups/{rbac_group_id}`, with the group's ID placed in the path. That call is named Get RBAC Group Claude Code Managed Settings, and it is part of the beta Claude Code Managed Settings API, which is not offered to organizations outside Claude Enterprise.